A developer building captions for a travel agency's video consultations wonders whether he must tell Zoom which language people are speaking, and how to do so if he chooses to.

In the Zoom Video SDK for Linux, setting the spoken language for live transcription is optional. When he wants it, the Zoom plugin's video-sdk/linux skill shows three steps on the live transcription helper, here called `ltt`. He fetches the list with `getAvailableSpokenLanguages()`, confirms that it is non-null and that `GetCount() > 0`, and passes an item's `getLTTLanguageID()` to `setSpokenLanguage()`:

```cpp
IZoomVideoSDKLiveTranscriptionHelper* ltt = video_sdk_obj->getLiveTranscriptionHelper();
IVideoSDKVector<ILiveTranscriptionLanguage*>* languages = ltt->getAvailableSpokenLanguages();
if (languages && languages->GetCount() > 0) {
    ltt->setSpokenLanguage(languages->GetItem(0)->getLTTLanguageID());
}
```

The example takes the first entry with `GetItem(0)`. The guard keeps the code from reading an item out of a missing or empty list.